**Q: I'm new to Claude Managed Agents and just tried the launch-your-agent skill. How does a run actually get started in the default build, and where do the files the agent makes end up?**

In the default starting build of launch-your-agent (a Claude Code skill from anthropics/launch-your-agent), a run begins with an Outcome kickoff, sent as a `user.define_outcome` event. An Outcome defines what "done" looks like: a task description, a rubric that a grader checks the work against, and an iteration bound. The default uses a text rubric and `max_iterations: 3`.

The agent writes its deliverables to `/mnt/session/outputs/`, and you fetch them from there through the Files API.